`/mnt/session/uploads/<file_id>` is the default sandbox location for a file mounted in a Claude Managed Agents (beta) session. It applies whenever the file resource has no `mount_path`, the optional field that chooses the file's location. This Python SDK call adds an uploaded file to an existing session without one:

```python
resource = client.beta.sessions.resources.add(
    session.id,
    type="file",
    file_id=file.id,
)
```

The uploaded file should have a descriptive name so that the agent can identify it.